**I've got a stack of agreements and want to ask the same questions of all of them. Can Claude put that in a grid?**

That is what the tabular review does. It is one of Claude's legal artifacts, the ready-made, editable templates in Anthropic's Claude for legal teams offering. You attach a set of agreements, and Claude lays them out with one row per agreement and questions worth asking across the top. Each answer links to the exact passage it came from, so you can check it against the wording, and risky answers are flagged. If you think of another question, adding a new column asks it about every agreement in the set.